**Q: How do I place a task on a worksheet in `differentiation.json`, and where do students write their answers?**

A: In the `k12-lesson-differentiation` skill, each task has its own key in the `shared` block, the registry of content used by more than one document. Tasks are pulled one at a time so that scaffolds can sit with the task they support. Each task is then followed by a `workspace` block, which gives room to write:

```json
{"type": "from_shared", "key": "t1", "label": "1"},
{"type": "workspace", "size": "med"}
```

The first block renders Task 1 as a numbered item. The skill asks for a `workspace` block after every other prompt students answer as well: the exit ticket, Reflect, If you finish early, and a tier-only extension.